Two prompts stop a developer at a climbing-gym chain who is generating a brand-new signer for Claude's access to the membership tools. The first asks for a key algorithm, and the second asks whether to lock the key with a password.

For an MCP tunnel in Claude Enterprise, both have clear answers. A new certificate authority (CA) should use an ECDSA key on the P-384 curve. The gym has chosen the **Your own CA** certificate option, under which the key must be ECDSA only, so RSA is ruled out, and the key must have no passphrase. The developer picks ECDSA P-384 and leaves the password empty. The named curves P-256 and P-521 are also accepted for ECDSA keys, while an RSA CA key of 2,048 bits or larger is allowed only under **Your own server certificate**.